Claude Opus 5.5 is stronger at producing documents and slides and at reviewing the ones it has produced. The practical effect is that its files come back more complete and more correct on the first pass. This applies to file-building tasks in Claude Cowork such as turning a single textbook spread into a slide deck and three reading handouts for one class period.